Context editing's availability, all at beta level, covers the Claude API, Amazon Bedrock and Amazon Bedrock (bedrock-runtime), Claude Platform on AWS, Claude Models on Google Cloud in both Anthropic managed and Google managed forms, and Microsoft Foundry. The feature is eligible for zero data retention (ZDR), though restrictions apply to Covered Models. Its edits, tool use clearing and thinking clearing, are applied in real time.